An invoice-reconciliation agent sometimes stops so that a bookkeeper can approve a match, and its developer notices that the request after a long pause costs more than its neighbors. Prompt caching on the Claude API explains the pattern. With a cache breakpoint at the end of each request and the 5-minute cache lifetime, every request in an agent loop reads the previous request's prompt from the cache and writes only the rest. Two kinds of request write their whole prompt: the first request of an attempt, and any request that starts more than 5 minutes after the one before it. To forecast the bill, the developer counts a full write for each of those and a read plus a partial write for the others. Anthropic priced its elapsed-time experiments by this rule, at Claude Opus 5.5's public list prices, and counted model tokens only.